**Checklist: what you produce in "AI Fluency for pK–12 educators"**

The Claude Academy course "AI Fluency for pK–12 educators" asks you to make things as well as study them. It teaches the 4D Framework (Delegation, Description, Discernment and Diligence) across four parts: "Introduction and AI Fluency framework" and "Using AI responsibly" have 3 lessons each, while "How AI works" and "Putting it all together" have 1 lesson each. Use this list to track your work.

- **A statement of values, goals and constraints.** You articulate these in "Introduction and AI Fluency framework", so that your later AI interactions begin from the right context.
- **A reusable context document.** It records your role, your students and your goals, and you keep it for future collaborations with AI.
- **Practice with the Delegation-Diligence loop.** This pairing of two framework competencies is the course's method for working ethically with AI, and it appears in "Using AI responsibly". You apply it to protecting student data, to responsible data handling and to the ethical gray areas that come up in teaching.
- **Personal ethical commitments.** You draft these yourself, starting from your own values.
- **An AI value document.** Like the commitments, it is grounded in what you value.
- **One complete 4D workflow.** In "Putting it all together", the last part of the course, you take a real task from your own work and carry it end to end using all four competencies of the framework.